**Is there a way to get policy templates for Claude Desktop settings without building them by hand? I need something for our device management tooling.**

Yes, the app can produce them. Claude Desktop v5.11492.0 (2026-11-12) added a command at Developer > Export Configuration Template. It exports policy templates in two formats, ADMX and Profile Manifest. You can choose which settings the export covers: those of standard Claude Desktop, those for third-party inference, or both sets together. If the command doesn't appear under Developer, check that the app is at v5.11492.0 or later, since that release introduced it.